**What a request to an EFS project must carry**

An EFS project, the Google Cloud project a platform enrolled in Enterprise Frontier Safeguards (beta) on Claude Models on Google Cloud (Google managed), refuses requests to EFS-covered models unless they name an active user profile. In the Python SDK the profile ID is passed like this:

```python
from anthropic import AnthropicVertex

client = AnthropicVertex(project_id="my-project", region="us")

message = client.messages.create(
    model="claude-fable-5-2",
    max_tokens=256,
    messages=[{"role": "user", "content": "Hello"}],
    user_profile_id="uprof_011CZkZCu8hGbp5mYRQgUmz9",
)
```

Traffic that shouldn't use EFS, namely the platform's own and that of end customers without EFS, goes through other projects.